Kofi, a data analyst new to the Claude API, described an arithmetic function to Claude and waited for Claude to run it. Nothing was computed.

In the Claude Cookbook calculator tool recipe (April 3, 2024, Python SDK, code set to `claude-opus-4-1`), Claude only requested the call, and the developer's own Python code executed it. The function `process_tool_call` passed `15910385 / 193053` to `calculate`, which returned the string `82.41459599177428`.

```python
import re


def calculate(expression):
    expression = re.sub(r"[^0-9+\-*/().]", "", expression)
    try:
        result = eval(expression)  # demonstration only
        return str(result)
    except (SyntaxError, ZeroDivisionError, NameError, TypeError, OverflowError):
        return "Error: Invalid expression"


def process_tool_call(tool_name, tool_input):
    if tool_name == "calculator":
        return calculate(tool_input["expression"])
```

Kofi needs a dispatcher like this one, called with the name and input from Claude's request. He should not ship the `eval()` line. The recipe calls it bad practice, uses it for demonstration only, and recommends a safer alternative in production, such as `ast.literal_eval` or a math parser.